A company that wants to automate its finances with Claude can find an integration for that purpose in the Claude marketplace. The entry's three-word tagline reads "Intelligent finance automation", and its description begins, "Connect Brex to Claude for automating your company's finances." The product behind that entry is Brex, and the stated aim of linking it with Claude is finance automation for the business.